# Troubleshooting: users cannot reach Claude around the Claude Enterprise seat migration

These symptoms can appear when an organization's Standard and Premium seats become usage-based Claude Enterprise seats. The number of people affected and the timing point to the cause.

**Claude is unavailable on migration day.** Anthropic converts the seats manually, with no admin trigger, and the transition involves a disruption. Users may be without access while the move to the new consumption model is in progress.

**Users are blocked unexpectedly once the migration ends.** Look first at the org-level spend limit in Organization settings → Usage. If an admin once set a $0 limit on usage credits, that $0 persists and can block the whole organization immediately.

**One person is blocked right away, or shortly afterward.** Check that person's individual spend limit, which carries over. On a Standard or Premium seat it counted only usage credits, shown as "extra usage" in settings. On a usage-based seat it counts everything the person uses. A $0 limit blocks the user right after migration, and a very low one such as $1 can do so soon after.

**One person lost access and the organization uses SCIM provisioning.** With SCIM enabled, the identity provider (IdP) is the source of truth for accounts. See whether the user is listed there and whether their email has changed, since Claude accounts are tied to email addresses. Confirming before the migration that every Claude Enterprise user is in the IdP is the preventive step.

**Old settings seem to linger.** Once the migration is complete, everyone should log out and back in, including the Primary Owner, Owners and Users. This refreshes the experience and ensures legacy settings are not cached.